**Following a video frame through the C# Zoom Video SDK samples**

This walkthrough traces a frame from the native Zoom Video SDK to a C# window. At each stage it records the verdict of the production review in the Zoom plugin's Windows UI integration guide, which is held in Anthropic's knowledge-work-plugins repository.

**Stage 1: native callbacks.** The C++/CLI wrapper, ZoomVideoSDK.Wrapper, sits between the SDK and C#. Its `SimpleNativeHandler` covers all 80+ delegate callbacks, and its use of `gcroot<T^>` prevents garbage collection. The review approves both, along with status messages on every operation and the handler cleanup in `StopVideoPreview`.

**Stage 2: YUV conversion.** YUV frame data becomes a bitmap through `LockBits`, 100x faster than `SetPixel` by the guide's figure. One low-severity flaw remains: the stride calculation is simplified, and the actual strides should come from `data->GetYStride()`, `GetUStride()` and `GetVStride()`.

**Stage 3: redundant code.** Because the wrapper performs the conversion, the copies in WinForms (lines 369-443, info) and WPF (lines 406-480, low) should be removed.

**Stage 4: throttling and threads.** Both samples cap video at 30fps, which in WinForms is credited with preventing UI overload. WinForms reaches the UI thread with `InvokeRequired` and `BeginInvoke`, while WPF uses the Dispatcher's `CheckAccess()` and `BeginInvoke`.

**Stage 5: display.** WinForms calls `.Image?.Dispose()` before assigning a new bitmap. WPF calls `BitmapImage.Freeze()` for cross-thread safety and sets `BitmapCacheOption.OnLoad` to handle streams properly.

Outside the frame path, WinForms is also credited with try/catch around all operations and a JWT token decoder that deals correctly with URL-safe Base64.